**The helper's line vanished before it could be read**

Felix was watching a line below his prompt in Claude Code that tracked a helper searching his Go repository. It disappeared the moment the work ended, and he wants to read what the helper actually did.

That area below the prompt input is the subagent panel, which shows rows for background subagents, the delegated assistants that run concurrently with the main conversation. When one finishes successfully, Claude Code removes its row immediately. It then shows `/tasks to see subagents` in the footer for 30 seconds, except in screen reader mode, where that footer hint doesn't appear.

During those 30 seconds, Felix runs `/tasks` and presses `Enter` on the subagent. That opens its transcript.